**Seeing which helper made a tool call, and why a cloud run logged nothing**

Aiko, a data engineer, logs every tool call that Claude Code makes. Her log mixes calls from the main session with calls from delegated helper agents, and a run in the cloud produced no entries at all.

Her logger is a Claude Code hook, a handler that runs automatically on events. Hooks from settings files, managed policy settings, and plugins also run on a subagent's tool events, such as `PreToolUse` and `PostToolUse`, which explains the mixed log. To label each line, her script reads the `agent_id` and `agent_type` fields from the JSON input that Claude Code sends.

The empty cloud log has a different cause. Hooks do run in Claude Code cloud sessions, but those sessions don't read her local `~/.claude/settings.json`, which is where she defined the logger. She needs to check which hooks carry over from her setup into a cloud session.